# Two PDF requests, compared step by step

An Agent Skill is a directory holding a `SKILL.md` file of instructions, often with further files that Claude opens only when it needs them. The two sequences below show how the wording of a request changes how much Claude reads. They apply to models that support Skills, such as `claude-opus-5-6`.

**Request A: "Extract the text from this PDF and summarize it."** The Skill here is a custom one named `pdf-processing`, which should not be confused with Anthropic's pre-built `pdf` Skill. Before the user types anything, the system prompt already carries one line about it:

`pdf-processing - Extract text and tables from PDF files, fill forms, merge documents. Use when working with PDF files or when the user mentions PDFs, forms, or document extraction.`

That line is the Skill's name followed by a description of what it does and when to use it. The request matches, so Claude makes one bash call:

```bash
cat pdf-processing/SKILL.md
```

The Skill also bundles `FORMS.md`, a form-filling guide. Nothing in the request involves a form, so the guide is never opened, and `SKILL.md` supplies everything Claude uses to finish.

**Request B: "Fill out this PDF based on what you know about me."** The user attaches `/mnt/uploads/order_form.pdf`, and the Skill in play is `pdf`. This time there are two calls:

```bash
cat /mnt/skills/pdf/SKILL.md
cat /mnt/skills/pdf/forms.md
```

Claude makes the second call after reading the result of the first, because `SKILL.md` points to `forms.md` and the task is a form. Each command returns the file's text as a tool result.

| | Request A | Request B |
| --- | --- | --- |
| Skill | custom `pdf-processing` | `pdf` |
| `SKILL.md` read | yes | yes |
| Form guide read | no | yes |